**Unrecognized model IDs in Claude Code**

An unrecognized model ID is one that the installed Claude Code version doesn't know, such as `prod-opus`, an alias defined at an organization's LLM gateway (the service that routes model names to a provider). Claude Code runs such a model on default assumptions in three respects: adaptive reasoning, the effort parameter, and the context window. This continues until a later Claude Code version recognizes the ID or the administrator maps it, so an upgrade can change those assumptions without producing an error.